An engineering manager at a payments startup counts the jobs his small team handles each week: planning a feature, writing it, reviewing pull requests, adding tests, updating docs and responding when something breaks at night. He wonders whether one kind of agent could help with all of them. Factory, an autonomous software engineering platform listed on the Claude Marketplace, calls its Claude-powered agents Droids. According to Factory's listing, Droids understand codebases and execute work across planning, coding, review, testing, documentation, incident response and more. That list lines up with the manager's week, from the first plan through to the overnight incident. The description comes from the listing itself, which also says the Droids draw context from repositories and connected tools.